**I botched a channel's instructions. Easiest fix is to remove the channel from Claude Tag and set it up fresh, right?**

Avoid that. Removing a channel from Claude Tag (Claude working in Slack) deletes the channel's sessions and its memory, and the removal can't be undone.

To correct instructions, send the setup request again through the Claude Tag API, a beta for Claude Enterprise organizations. For a channel that is already set up, the request replaces the settings you send and keeps the rest. With the Python SDK:

```python
client = anthropic.Anthropic()

channel = client.beta.organization.claude_tag.slack_channels.create(
    slack={"workspace_id": "T01ABCD2EFG", "channel_id": "C05HJKL6MNP"},
    settings={"instructions": "Answer in the language of the question."},
)

print(channel.id)
```

Reserve removal for channels whose sessions and memory you are prepared to lose permanently.